A developer who notices Claude Opus 4.8 completing only the stated request, with nothing extra added, should look at how the effort parameter (the trade between capability and speed or cost) is set. That narrow scope, which helps both latency and cost, appears because the model respects effort levels strictly, particularly the lower ones. The two levels where it happens are `low` and `medium`.